**To be safe, I've been asking Claude to keep nearly everything from a contract in its summary. Longer means more accurate, doesn't it?**

Length doesn't settle accuracy, and a summary that keeps nearly everything misses a separate goal. Two success criteria apply together to Claude's legal summaries. Factual correctness means that the summary accurately represents the facts, the legal concepts and the key points in the document. Conciseness means that it condenses the document to its essential points without losing important details. A near-complete copy of the contract hasn't been condensed, and a very short summary that omits an important term has lost detail that conciseness requires it to keep. Assess each summary on both criteria.